`InvokeModel` can be called on Amazon Bedrock's `bedrock-runtime` endpoint through an AWS SDK such as Boto3, which is the alternative to using one of Anthropic's client SDKs. In such a call to Claude, the developer sets `anthropic_version` in the request body. The Anthropic SDK's default API version, `2026-10-21`, does not apply to these requests. Boto3 for Python is installed as follows:

```bash
pip install "boto3>=1.28.59"
```